Helen, an office manager, heard that Claude has ready-made setups for operations work but can't find where to get one. These are plugins, which bundle skills, connectors, and sub-agents, and installing one takes four steps:

1. Open the Customize menu in Claude's left sidebar, or go to claude.ai/customize on the web. Customize holds plugins, skills, and connectors in one place.
2. Open the Plugins tab.
3. Open the Discover tab to see what is available.
4. Select a plugin and click "Add."

The starting point depends on her interface. If the message box shows "Chat" and "Cowork" options and she wants to use Cowork, she opens the "Cowork" tab first and then Customize. In the new Claude experience, she opens Customize directly. Someone who built a plugin themselves can upload the custom plugin file instead.